The Claude for Manufacturing plugin supports four connectors: Microsoft 365, Oracle NetSuite, Infor M3 and Autodesk Fusion. When a user names one of them during setup, the `onboarding` skill has Claude test it right away, establishing what is live, what is not, and what the connector actually returns for that account. The test checks reachability and shape only, and no business data is pulled during this step.